Fatima, a research assistant, notices that her agent eventually produces a correct cleaned dataset but takes far longer than it should. She has been checking only the finished file, which gives no hint of where the time goes.

The agent is following an Agent Skill, instructions in a `SKILL.md` file, and refining a skill calls for reading execution traces (the record of steps the agent took), not just final outputs. When a trace shows time wasted on unproductive steps, three causes are common:

- Instructions are too vague, so the agent tries several approaches before finding one that works.
- Instructions don't apply to the current task, yet the agent follows them anyway.
- Too many options are presented without a clear default.

Fatima can match each detour in the trace to one of these causes and revise the responsible part of her skill.